Two tickets reach Yusuf at a theater's IT desk. The box office says every message in its shared ticketing mailbox shows "Can't check this email's label" in the Claude pane. A stage manager on an old Outlook installation sees the same words on every draft.

Both follow from sensitivity label blocking, the Enterprise plan feature that stops Claude from reading content with chosen Microsoft Purview sensitivity labels, but the causes differ. While an organization blocks at least one label, email in a shared or delegated mailbox shows "Can't check this email's label", because Claude for Outlook does not support these mailboxes. Yusuf can tell the box office that the mailbox type is the reason.

The stage manager's problem has a fix. In some older versions of Outlook, every draft shows that message while a label is blocked. Updating Outlook or using Outlook on the web resolves it.